"Your own server certificate" begins in your certificate system rather than in the cluster of a Claude Enterprise MCP tunnel. There you create a self-signed root certificate authority (CA) that meets all the CA certificate requirements, dedicate it to the tunnel, and save its certificate as `ca.crt`. You then issue `tls.crt` and `tls.key` directly from that CA, and they must meet all the server certificate requirements.